`claims.email` pins the readable Google service account address in an Anthropic federation rule, the resource that admits Google identity tokens to the Claude API under Workload Identity Federation. Add it alongside `claims.sub`, the account's stable numeric ID, so that a token has to match both. Tokens requested from the metadata server need `format=full` to carry the `email` claim. Inside the rule, the pair looks like this:

```json
{
  "match": {
    "claims": {
      "sub": "104892101234567890123",
      "email": "inference-worker@my-project.iam.gserviceaccount.com"
    }
  }
}
```